Drafting the narrative for a quarterly business review (QBR) takes two inputs, account data and a playbook. The Agent SDK workshop (anthropics/agent-sdk-workshop) suggests an agent that pulls both and produces the draft, with `researcher` and `writer` as its sub-agents. The tools come from the `support`, `knowledge` and `memory` categories, which are already in the workshop's library. That suggestion is listed under the name QBR prep.